Near the end of a heavy week, a graduate student named Leila wants to stop the extra model calls that check Claude Code's changes for vulnerabilities, while keeping the free warnings on risky edits. Her labmate has a different wish: he is recording a demo and wants no security checks at all for an afternoon, without reinstalling later.

Both use Claude Code's security-guidance plugin, and each has a single environment variable to set.

Leila sets `ENABLE_CODE_SECURITY_REVIEW=0`, which disables all model-backed reviews at once. That covers the end-of-turn diff review and the commit and push review. The per-edit pattern check makes no model call, so it keeps working at no cost.

Her labmate sets `SECURITY_GUIDANCE_DISABLE=1`. This disables the plugin entirely without uninstalling it, so it remains installed on his machine.